After upgrading from a v0.x release of Claude Code Action, a fintech team notices something missing. They used to see a comment on each pull request showing how far Claude's review had got, and they want it back. Setting `track_progress: true` on `anthropics/claude-code-action@v1` enables tracking comments like those in v0.x. The example in the solutions guide, `docs/solutions.md` in anthropics/claude-code-action, sets it beside the API key:

```yaml
      - uses: anthropics/claude-code-action@v1
        with:
          anthropic_api_key: ${{ secrets.ANTHROPIC_API_KEY }}
          track_progress: true # ✨ Enables tracking comments
```

That example, named "Claude Auto Review with Tracking", also listens for four pull request event types, where the basic example uses only `opened` and `synchronize`:

```yaml
on:
  pull_request:
    types: [opened, synchronize, ready_for_review, reopened]
```